Copying a host and port into a server label is one way to break a request that uses the beta MCP connector, the Messages API feature for reaching remote Model Context Protocol (MCP) servers. The colon in `localhost:8080` is an unsupported character, and on Claude Opus 5.6 and Claude Sonnet 5.6 the API answers with a 400. Blank names and names that run too long fail the same way on those two models. Something brief like `example-mcp`, written only with ASCII letters, digits, underscores and hyphens, avoids the problem. The error code that identifies this failure is `mcp_server_name_invalid`.